On a new machine that has never had an interactive Claude Code session, Claude Code doesn't yet know about Anthropic's official marketplace, the plugin catalog named `claude-plugins-official`. Claude Code adds it for you at the first interactive terminal session, which hasn't happened on such a machine. A setup script that installs official plugins there has to register the catalog first, by running `claude plugin marketplace add anthropics/claude-plugins-official` ahead of its install step.